**Design note: what the model × effort staircase walk assumes**

The staircase walk is a cost-reduction search for Claude-powered apps with an eval. It arranges Claude model tiers as rows by capability and effort notches as columns from low to high, then moves monotonically from the top-left cell. The cells that pass a quality floor registered in advance cluster toward the upper right, and the least expensive passing cell lies near the lower-left edge of that cluster. A search plan should be clear about which regularities make this safe.

**Relied on: cost rises with effort inside a row.** This was measured in every row. It says nothing about ordering between rows, since cost bands across tiers can overlap.

**Relied on, and named in the plan: quality rises with tier at fixed effort.** It held in every measured pair. This is the load-bearing assumption. Where it bends, the walk prunes the wrong cells, and catching that is part of the purpose of a registered confirm run.

**Never relied on: quality rising with effort.** Along this axis quality is only weakly monotone. In one measured model family, the high notch scored below low on single-run screens while costing 1.7× the tokens. The difference was a tie within the noise band of about ±6.

**Kept outside the grid: the frontier tier.** Where a tier exists above the default top row, it serves as a quality probe and is not a cost candidate. It has repeatedly priced above the top row's medium cell, at about 7× the eventual winner in one measured migration. A cost-plausibility screen, which projects a tier's low-effort cost, makes this decision for each workload.